**Questions developers ask about the code execution tool in Agent Skills requests**

Agent Skills are packages of specialized expertise that Claude can use in a Messages API request. These answers cover the tool that they depend on.

*Can I use a Skill without any tools?*
No. Code execution is required for Skills, so the request has to enable the code execution tool in `tools`, and `model` has to be one that supports that tool:

```python
tools=[{"type": "code_execution_20260521", "name": "code_execution"}]
```

*My project already uses `code_execution_20250825`. Must I switch?*
No. Every current version of the code execution tool meets the Skills requirement, and `code_execution_20250825` is one that works. For whichever version you choose, copy the tool `type` exactly as the code execution tool page lists it.

*Is `"version": "latest"` how I choose the tool version?*
That field belongs to the Skill. It sits inside an entry of `container.skills`, such as `{"type": "anthropic", "skill_id": "pptx", "version": "latest"}`, and it asks for the most recently published version of that Skill. In the same entry, `skill_id` identifies the Skill (`"pptx"` is PowerPoint), and `type: "anthropic"` says that Anthropic manages it. The tool version appears in the `type` string under `tools`.

*Why do the result blocks mention Bash when I enabled code execution?*
The code execution tool hands a Skill's code to its Bash sub-tool. A generated file therefore shows up as a `bash_code_execution_output` item nested in a `bash_code_execution_tool_result` block. Current code execution tool versions return these result types.